Three tool changes stopped requiring an edit to `tools` on the Claude API on September 22, 2026: introducing a new tool, altering a tool's schema, and upgrading a server tool to a newer version. None of them invalidates the prompt cache when the complete definition travels in a mid-conversation system message, inside a `tool_addition` block:

```
tool: {"type": "tool_definition", "definition": {...}}
```

The capability was a beta. It shared its header, `inline-tools-2026-09-15`, with adding and removing tools by reference.